**I'd like my agent to keep starting workflow runs, but I don't want a run's plan defining new agents inline. What do I set in the Anthropic Terraform provider?**

Disable `multiagent.multiagent_20261001.workflows.enabled.inline_agents` on the `anthropic_beta_agent` resource. This attribute controls whether a workflow run's plan can define inline agents. It defaults to enabled, so you have to switch it off explicitly. Keep in mind that removing the attribute from the configuration keeps the current value: once you have disabled inline agents, deleting the setting leaves them disabled, and you need `enabled = {}` to allow them again.

```terraform
multiagent = {
  multiagent_20261001 = {
    workflows = { enabled = { inline_agents = { disabled = {} } } }
  }
}
```